`stopped_text` holds the wording that Anthropic's Python async tool loop tutorial for the Claude Messages API gives to a background call that it stops mid-run. The text says that the call was stopped before it finished and that its outcome is unknown. The package's name goes in front, and the `tool_result` block gets `"status": "failed"`.

```python
stopped_text = (
    "This tool call was stopped before it finished. Its outcome is unknown."
)
result = {
    "type": "tool_result",
    "tool_use_id": tool_use_id,
    "content": f"{packages[tool_use_id]}: {stopped_text}",
    "status": "failed",
}
```